A well-formed request can be turned away by the Claude API because the service is temporarily too busy, either from heavy demand or from hitting its capacity. The right response is to try again with exponential backoff, where each wait is longer than the previous one. This situation differs from a 429, which concerns the caller's own limits or spend cap. It is reported as HTTP 529 Overloaded, with the error type `overloaded_error`.